**Q: I've got our company's code style guide and some notes on how we'd like Claude to behave. I'm hunting through Claude Code's managed settings for a key like `permissions.deny` to enforce them. Which one is it?**

That material belongs in a managed CLAUDE.md, the organization-wide instruction file for Claude Code. Three kinds of content go there: code style and quality guidelines, data handling and compliance reminders, and behavioral instructions for Claude. These are guidance. They shape what Claude does, but they aren't hard enforcement. Managed settings such as `permissions.deny` or `sandbox.enabled` cover technical controls that the client enforces regardless of Claude's decisions. If you'd like to avoid deploying a separate file, the `claudeMd` key carries managed CLAUDE.md content inside `managed-settings.json`.